A publishing group is selling its audiobook division, and Helen, who manages the division's Claude workspace, has been told it will sit under the buyer's corporate umbrella. She expects her team structure and permission settings to travel along with it.

They won't carry over. On a Claude Enterprise plan, groups are managed at the parent organization level and propagate to child organizations. Moving an organization from one parent to another happens on request and is rare in practice. When it does happen, the organization's groups and roles become undefined and must be re-created.

Helen should plan time for that rebuild. She creates roles again with "Add role" in Organization settings > Roles, creates groups again with "Add group" in Organization settings > Groups, assigns each group to its custom roles, and adds members to the appropriate groups.